A museum's collections assistant has a freshly stored credential sitting in its Kubernetes cluster, yet the running pods still use the previous one. The engineer also wants a way back if the change goes wrong.

For a Claude Enterprise MCP tunnel installed with Helm and a self-created Secret, the value `tunnel.connectTokenSecret` names the Secret that holds the connect token. The switch goes like this:

1. Write down the name currently in `tunnel.connectTokenSecret` in `values.yaml`.
2. Replace it with the new Secret's name and apply the change.
3. Wait until no old pod remains and every new pod is Ready, which means connected to Anthropic.

Should the new pods fail to become Ready, the engineer keeps the old token, puts the recorded name back, and applies that change. This fallback is available only before revocation: once the Owner revokes the old token, don't roll back to a revision that names an old Secret.